**Async call eligibility: a custom tool that the request defines**

An async call is a tool call that the application answers first with `status: "running"` and finishes later. The Claude API permits this only when the called tool is a custom tool and the request defines it in `tools`. Once a request stops defining the tool, its call can't be async. Keep the definition in every later request of the conversation, including after the call ends, or the request returns a 400 error. A model that supports async tools is also required.